**Comparison: what the ip-legal `clearance` skill supplies and what remains for people**

`/ip-legal:clearance` is the first-pass trademark triage skill in the ip-legal plugin of Anthropic's claude-for-legal repository. Its instructions to Claude divide the work as follows.

| Topic | What the skill supplies | What remains for people |
|---|---|---|
| Searching | A triage of the proposed mark | TESS, state-registry, common-law, international and design-mark searches, plus a watch-service check, none of which the skill replaces |
| Next steps | A closing decision tree, per `## Outputs` in the plugin's CLAUDE.md, tailored to the triage result | The lawyer picks a branch |
| Attorney meeting (Role is Non-lawyer) | A 1-page brief | The user brings it to an attorney |
| Finding counsel (Role is Non-lawyer) | Referral pointers | The user contacts the regulator or directory |

The decision tree begins from five default branches, which are draft the X, escalate, get more facts, watch and wait, and something else. Claude is not locked into them.

The brief exists to shorten the attorney conversation. It sets out the proposed mark and its goods/services and classes, records knockout issues (intrinsic bars to the mark) and similar marks if any turned up, states what was and wasn't searched, and lists the three questions to ask the attorney.

For referrals, the skill names the professional regulator's referral service as the quickest place to begin. US users are pointed to the state bar, and users in England & Wales to the SRA or Bar Standards Board. The Law Society serves Scotland, Northern Ireland, Ireland, Canada and Australia, and elsewhere the local equivalent applies. The skill also mentions the member directory of registered trademark practitioners kept by INTA (International Trademark Association).